**If I request a `@Generable` type from a Claude model that can't do structured output, I assume Claude for Foundation Models just falls back to plain text?**

It throws instead. Structured output, where you mark a Swift type `@Generable` and request it with `generating:`, needs a model whose declared capabilities include it. When the chosen model lacks that capability, the Claude for Foundation Models Swift package (beta) raises `LanguageModelError.unsupportedGenerationGuide` and does not degrade silently.

All compiled-in model constants, such as `.sonnet5`, include structured output. The place to check is a `ClaudeModel` you build yourself for an ID that isn't compiled in, since you declare its capabilities by hand.